Kwame wrote a back-and-forth tutoring prototype with the Claude Agent SDK for TypeScript, following an early example of the experimental session functions. After an upgrade, his call to `receive()` no longer matched the API.

He was using the v2 session APIs, which version 0.1.54 added as an experimental way to make multi-turn conversations simpler. That release introduced three functions: `unstable_v2_createSession`, `unstable_v2_resumeSession` and `unstable_v2_prompt`. Version 0.1.72 then changed the V2 session method `receive()` to `stream()`, for consistency with Anthropic SDK patterns.

The repair was a rename: wherever Kwame called `receive()` on a V2 session, code for 0.1.72 calls `stream()`. These APIs were released as experimental and carry the `unstable_v2_` prefix, so he checks the release notes for them whenever he upgrades.